**Overriding config for individual browser tools**

Config overrides for browser tools in the Claude Platform's beta Messages API are defined per tool, with one object type for each. The tools that list network requests, read the accessibility tree, right-click and capture the viewport map to their override objects as follows:

| Tool | Config override object |
|---|---|
| `read_network` | `BetaBrowserReadNetworkConfig` |
| `read_page` | `BetaBrowserReadPageConfig` |
| `right_click` | `BetaBrowserRightClickConfig` |
| `screenshot` | `BetaBrowserScreenshotConfig` |